Debugging a failed Claude API call in Python starts with asking whether an error response arrived. If one did, the status is in `status_code` and the raw `httpx2.Response`, headers included, is in `response`, both on the Anthropic Python SDK's `APIStatusError`. If the API was unreachable or the request timed out, the place to look is `__cause__`, which holds the underlying exception. That case raises `APIConnectionError`, or its subclass `APITimeoutError` for a timeout.